A student preparing a paper may want to spot holes in a literature review, develop research questions, weigh a methodology or understand a dense article. Later, the same student may need an outline, comments on a draft, help with a bibliography and citations, or advice on structure and clarity. These are the research assistance and writing support uses of Claude for Education, the university-sponsored Claude plan. One limit applies throughout: the university's academic integrity policies govern this use, and work assigned to be done independently should not be completed by Claude.